Searches come back empty and page fetches fail for a gardening-advice agent on Claude Managed Agents. Its cloud environment uses `limited` networking with nothing in `allowed_hosts`, because the developer believed that list governed only the sandbox. On October 7, 2026, it began applying to the `web_search` and `web_fetch` tools too.

Under `limited` networking in a cloud environment, a `web_fetch` call for a URL on a host that `allowed_hosts` does not match returns a `url_not_allowed` error result to the agent. `web_search` behaves more quietly and omits results from such hosts. With no hosts listed, neither tool returns a page or a search result, which is the symptom here. The developer can add the horticulture sites to `allowed_hosts`, which also opens them to the sandbox. Environments with `unrestricted` networking and self-hosted environments do not limit these tools.